**The first unfinished required step on the Claude for Government Readiness page**

On an organization's Readiness page in Claude for Government, the first unfinished required step explains why it is blocked. It then does one of two things. Either it offers a button that opens the page where the fix is made, or it names the party it is waiting on. Examples of the second case are **Waiting on Anthropic** and **Waiting on your tenant admin**.